The US-only inference setting, which keeps Claude's model processing inside the United States, is available only on usage-based Claude Enterprise plans. Organizations on a Team plan do not get it, and neither do organizations on a legacy seat-based Enterprise plan. For those two plan types the setting does not appear at all, so there is no toggle to find.